# How to measure the processes and threads one Claude Code session needs on a self-hosted runner

Claude Code self-hosted environments, in public beta on Team and Enterprise plans, run cloud sessions on runners you operate. Sizing a runner's process and thread limit starts with one session's peak, measured on the host. On Kubernetes, the host is the node.

1. **Isolate one runner.** Start it with `--capacity 1`, the flag that caps concurrent sessions, and with nothing else in its container or systemd unit. Choose a host that runs no other runner. Make it the only runner in its environment too, for example by creating an environment for the test, since sessions are routed to an environment and not to a runner. Hold off on starting a session until step 2 is done.
2. **Locate its cgroup directory.** On the host, not inside the container, get the runner's process ID (`ps` works) and read `/proc/<pid>/cgroup`. A line containing `:pids:` indicates cgroup v1: append the text after `:pids:` to `/sys/fs/cgroup/pids`. A single line starting with `0::` indicates cgroup v2: append the text after `0::` to `/sys/fs/cgroup`.
3. **Run a representative build in one session.** Read `pids.peak` in that directory once the build finishes. Where the file doesn't exist, read `pids.current` every second during the build and keep the highest number. Treat that number as a low estimate, because a spike between two reads goes unseen.
4. **Multiply.** Use the runner's `--capacity` for a limit on one runner's Pod, container, or unit, or the sum of capacities when several runners share the limit. Add the peak of anything else under the same limit, such as another container in the Pod.
5. **Set the limit above the result.** More headroom allows heavier builds, and less stops a fork bomb sooner.